**Acting on reviewer comments in a Word document**

When a draft comes back with comment threads, each one points at a passage that needs attention. A prompt such as "Address the comment on the liability section" gets the anchored text revised and a reply posted in the thread describing the change, and several threads can be handled in turn. The capability is called comment-driven editing, and it belongs to Claude for Word, Anthropic's Word add-in for Pro, Max, Team, and Enterprise plans.